**Q: As a longtime copywriter, I want to know how much human editing remains when Anthropic's Austin Lau drafts ad copy with Claude.**

By his account, the output is a starting point. In Anthropic's January 2026 article on his Claude Code workflows, the growth marketer said, "Claude is a great brainstorming partner, but sometimes it doesn't get it right on the first try." Much of his work is going back and forth to refine the copy. He checks whether the value proposition lands, whether the tone is right and whether a headline stands out from competitors. Human judgment also shapes the inputs: Lau said all the copy and examples given to Claude "were written in partnership with the product marketing and copywriting teams" at Anthropic.